Global endpoint pricing is a pricing change for Claude that Anthropic introduced on September 29, 2025. It applies to two platforms, Amazon Bedrock and Vertex AI. The change did not extend to the Claude API itself, where pricing was unaffected by the introduction of global endpoint pricing.